Blocking requests, awaited requests and streamed replies to Claude can all come from one Python library. That same library works with Microsoft Foundry, with both Google Cloud offerings (Claude Models on Google Cloud, in its Google managed and Anthropic managed forms), with Claude Platform on AWS, and with Amazon Bedrock. The library is the Anthropic Python SDK, Anthropic's client for the Claude API in Python, and its install command is `pip install anthropic`.